Min-max normalization is restricted by the trade-study-report skill in Anthropic's Claude for Manufacturing plugin: Claude is told not to use it when a trade study has fewer than about four options, the candidate designs being compared. The skill gives two reasons. Min-max turns any difference, however small, into 0 against 1, and it can flip the ranking on the same data. The skill's default for a measured criterion is ratio normalization, which preserves proportions.